`pool` is another name for an environment in Claude Code self-hosted environments (public beta, Team and Enterprise plans). It still appears in metric series and in a few API fields. The field `pool_id` holds the environment ID, and its value has the form `ccpool_...`. Command-line flags and environment variables use the word `environment` instead, as in `--environment-secret-file`. The `pool` spellings of flags and variables are deprecated, but they continue to work.